`computer_20251124`, an earlier version of Claude's computer use tool that requires a beta header, has suggested `effort` defaults based on Anthropic's internal benchmarking. On Claude Opus 4.7 the suggested default is `high`, with `low` for high-throughput or cost-sensitive workloads. On Claude Sonnet 4.6 and Claude Opus 4.6 it is `medium`, which gives the best accuracy-to-cost ratio on those two models. All three models support computer use only through this tool version.